**Invalid thinking signature on the Claude API, and `drop_block` doesn't help**

*Claude Sonnet 5.6 returns an invalid signature 400. I have the beta header and `"drop_block"` set. Still failing. Why?*

Read the rest of the message. Two errors share this opening clause:

```
Invalid `signature` in `thinking` block
```

When a sentence saying the block is "bound to a different conversation" follows, the history changed after the block was produced. That is the case `prefix_mismatch_behavior: "drop_block"` handles under the beta `thinking-binding-controls-2026-08-01`. When the sentence is missing, the signature itself was tampered with. A tampered signature always returns a 400, whatever value `prefix_mismatch_behavior` holds and also when it is unset. Error handling should test for that sentence to tell the two cases apart.